A share that fails to start in the Zoom Video SDK for Windows is reported with two arguments, the share helper and the user, through `onFailedToStartShare`. Changes in share status, share content and content size add a third argument, an `IZoomVideoSDKShareAction* pShareAction`, and are delivered by `onUserShareStatusChanged`, `onShareContentChanged` and `onShareContentSizeChanged` respectively. According to the partner-built Zoom plugin in Anthropic's knowledge-work-plugins repository, these four methods form the share group of the C++ callback interface `IZoomVideoSDKDelegate`.

```cpp
virtual void onFailedToStartShare(IZoomVideoSDKShareHelper* pShareHelper,
                                 IZoomVideoSDKUser* pUser) = 0;
virtual void onShareContentChanged(IZoomVideoSDKShareHelper* pShareHelper,
                                  IZoomVideoSDKUser* pUser,
                                  IZoomVideoSDKShareAction* pShareAction) = 0;
```